**Besides role ARNs, does the EFS storage stack report anything when it finishes?**

*I'm reviewing the Amazon S3 CloudFormation template for a customer-held bucket and want to know which basic values come back.*

On Claude Platform, the Enterprise Frontier Safeguards (EFS) stack for a customer-held bucket has four outputs that aren't role ARNs:

| Output | Meaning |
|---|---|
| `BucketName` | The bucket |
| `BucketRegion` | The region of the bucket and key |
| `KeyArn` | The KMS key that encrypts the bucket |
| `TemplateVersion` | The version of the file, with value `"2"` |

A single region output is enough because the bucket and its key share a region. The template copy that Anthropic publishes in its documentation is for review only. Your customer runs only the file from the **Connect storage** dialog box.